Every event, the last one included, should reach the application's handler before a Claude Managed Agents client decides to quit. This TypeScript code therefore calls its own `handle` function first and tests for an exit second:

```ts
const stream = await client.beta.sessions.events.stream(session.id)
for await (const event of stream) {
  handle(event)
  if (event.type === 'session.status_terminated') break
  if (event.type === 'session.status_idle') {
    if (event.stop_reason.type === 'requires_action') continue
    break
  }
}
```

Termination exits, and so does an idle for `end_turn`, `retries_exhausted` or `budget_reached` (unless the budget is about to be changed or removed). An idle for `requires_action` continues, although on a self-hosted sandbox with no pending call it indicates a failed worker. The check is known as the idle-break gate.